The `name` and `description` of an organization webhook endpoint (Claude API, beta) get encrypted with your customer-managed encryption key at two moments: when the endpoint is created, and whenever any update is sent to it. The signing secret, which your receiver uses to verify deliveries, has its own triggers: creating the endpoint or replacing the secret. These rules apply when the organization's default workspace, where the endpoints are stored, uses such a key.